**Claude Tag runs tasks in the cloud**

Claude Tag, which is Claude working in a Slack workspace, runs its tasks in the cloud. Because of that, Claude keeps working after you close Slack. You can mention `@Claude` with a task, quit the app, and let the work continue. Claude posts the result in the thread where you asked.